"Which record is blocking this?" asks a developer of an auction-catalog description writer, after a gallery's signup is refused as a duplicate. She dumps the whole error, expecting an ID, and finds none.

With linked billing in Claude Platform OAuth (beta), `user_profile_already_linked` reveals only which side already has a connection, the record tying a customer's Claude organization to one of the app's user profiles. The start of `error_description` carries that signal:

- `This organization already has an active connection`: the gallery's organization is connected through another of her profiles.
- `This user profile already has an active connection`: the profile she sent is tied to another organization.

The profile holding the connection goes unnamed in the error. Anthropic also doesn't show which organization a profile is linked to, so the gallery has to confirm that detail itself.